`platform.claude.com/keys/workload-identity` is the Claude Console address for creating the `org:admin` federation rule that lets automation manage Workload Identity Federation. Select **Connect workload**, define one rule for the workload, and set its OAuth scope to `org:admin` under **Advanced rule options**. The wizard either creates a service account with the Admin organization role or has you choose an existing admin service account as the target. Match one exact workload identity, for instance a GitHub Actions workflow in your infrastructure repository, and avoid broad patterns.